**Briefing: checks on the judge's own conclusions in /math-proof:siege**

Anthropic's math-proof plugin offers /math-proof:siege, a multi-agent Claude Code skill for hard mathematics problems. A judge sub-agent sends rounds of queries to independent workers, rewrites a running summary, and keeps a ledger in which the headline claim is tagged [GOAL]. Four instructions in the judge's plan brief limit what it may take on trust.

*The summary.* Under the retrieval rule, the running summary is a compression that "can drop or invert what a result actually said." Before the judge relies on or contradicts an earlier result, whether in the summary rewrite, a ledger line, its choice of target or a decision to conclude, it reads that result's answer file and works from the actual text.

*Pessimistic verdicts.* A finding that a question is "established: open", or that the goal lies beyond the state of the art, must not pass to later rounds as settled. The judge reopens the question and points attempt queries, which try to settle a question, directly at it.

*A single line of attack.* While the [GOAL] line is OPEN, the brief prefers using most of the query budget, on the grounds that parallel queries are cheap and independent. The queries should differ in substance and not only in wording.

*Unchecked proofs.* The audit rule holds in every round. A complete written proof or refutation of the goal, or of a goal the judge raised away from, that fewer than two verify queries have certified forces the round to include the one or two independent checks still missing. The refutation of a raised goal is exempt. Where several complete proofs exist, both checks go to the most complete one, and a third is added only when it checks something new.